Usage analytics gives administrators a per-user view of activity in Claude Desktop on 3P (third-party mode). It is available to an organization managed from the Enterprise Admin Console, and the organization has to turn it on. With it on, the organization's administrators can see each user's sessions, tokens, and estimated cost. Users' apps report these counts to Anthropic, in reports that carry no prompt, response, or file content.